`_offset` and `_page` are two FHIR pagination parameters listed in the pagination reference of the `fhir-developer` skill, which belongs to Anthropic's Claude for Healthcare plugin. `_offset` is a starting index, is 0-based, and defaults to 0. `_page` is described as an alternative to offset: it is a 1-based page number and defaults to 1. With `_count`, the number of results per page, set to 10, the reference's next-page URL starts at index 10:

```
https://fhir.example.org/Patient?name=Smith&_count=10&_offset=10
```